Nobody on the karaoke song-request app's team remembers when the `ant` CLI went onto the shared office Mac. An admin now wants to sign in to their Claude Console organization with the `org:admin` scope, which requires the latest version of the CLI.

Checking takes one command, `ant --version`, whose output she holds up against the newest release listed at https://github.com/anthropics/anthropic-cli/releases. If the two differ, she installs the current version. A Mac gives her a choice. The curl script works on macOS, Linux and Windows Subsystem for Linux (WSL):

```bash
curl -fsSL https://platform.claude.com/install/ant.sh | sh
```

Homebrew is an option for macOS:

```bash
brew install anthropics/tap/ant
```